**Q: Claude Code says there's a new version, but when I try to upgrade with my package manager, it fails. Is my install broken?**

The failure may just be a matter of timing. It is a known issue that Claude Code may notify you of an update before the new version is available in the package manager that you installed from. This concerns installations through Homebrew, WinGet, apt, dnf, and apk. The notice can arrive first, so an upgrade such as `brew upgrade claude-code` or `winget upgrade Anthropic.ClaudeCode` may not have the new version to install yet. If an upgrade fails, wait and try again later.